**Preparing a fresh Debian or Ubuntu system for Claude Code via apt**

A newly installed Debian or Ubuntu machine may not have the tools needed to fetch and check the Claude Code signing key. A `command not found` message from `curl` or `gpg` is fixed by installing both:

```bash
sudo apt install curl gnupg
```

With those in place, create the keyring directory using `sudo install -d -m 0755 /etc/apt/keyrings`, and then save the key there:

```bash
sudo curl -fsSL https://downloads.claude.ai/keys/claude-code.asc \
  -o /etc/apt/keyrings/claude-code.asc
```

The result is `claude-code.asc`, which should be verified with gpg before it is trusted.